An owner who wants skill output in Notion names a parent page or database one time, when a skill first requires it. An owner who chooses Canva gives a brand kit's name and id, or "none", also one time, either at Step 4 of the `brand-style` skill or on first need. The remaining choices are "docx", "md", "best for skill" and the default, "visual artifacts". All of this is stored under Output preference, Notion destination and Canva brand kit in the `## Business context` profile of `smb-onboard`, in Anthropic's Small Business plugin.